# Three forms of Claude Code's "This organization has been disabled" error

All three messages below mean that the API turned down a Claude Code request because the credential belongs to a disabled organization. The wording decides what you do next.

**Does the message say `to use your subscription instead`?**

```text
Your ANTHROPIC_API_KEY belongs to a disabled organization · Unset the environment variable to use your subscription instead
```

The variable probably holds an old key, perhaps from a previous employer or project. Clear it and relaunch. On macOS or Linux, run `unset ANTHROPIC_API_KEY` and then `claude`. In Windows PowerShell, run `Remove-Item Env:ANTHROPIC_API_KEY` and then `claude`. The `/status` command confirms the authentication method now in use.

**Does it say `Update or unset`?**

```text
Your ANTHROPIC_API_KEY belongs to a disabled organization · Update or unset the environment variable
```

The same variable is at fault, but Claude Code found no claude.ai login to fall back to. You have two options: unset the key in your shell and run `/login` in a session, or replace the key with one from an active Console organization. In bare mode, replace the key.

**Does it start with `API Error: 400`?**

```text
API Error: 400 ... This organization has been disabled.
```

Check your other credentials, such as the saved login or a key supplied by `apiKeyHelper`, the setting whose command Claude Code runs to obtain a key. Run `/status` in a session to find the credential in use, then replace it. When that credential is a saved login, sign in with a different account or contact support.